Students using Daniel's math homework app can open a panel titled "How I worked this out", which displays Claude's reasoning. He is upgrading the app to Claude Opus 4.8 and wants that panel to keep working, but he doesn't know whether a default he relied on is different there.

The `migrate` subcommand of the `claude-api` skill, bundled with Claude Code, covers this under silent default handling. On Claude Opus 4.8 and Claude Opus 4.7, when an application surfaces reasoning to its users, the skill opts back into thinking summarization with this setting:

```text
thinking.display: "summarized"
```

The condition is that users see the reasoning, and Daniel's panel meets it. He runs `/claude-api migrate` with his scope and Claude Opus 4.8 as the target, then checks the panel himself.